**`claude-model` and `claudecode-timeout`**

`claude-model` and `claudecode-timeout` are optional inputs of the claude-code-security-review GitHub Action. The first names the Claude model to use and defaults to Opus 5.6, whose model name is `claude-opus-5-6`. The second is the timeout for the Claude Code analysis, expressed in minutes, and its default is `20`. Written out explicitly, the defaults look like this:

```yaml
      - uses: anthropics/claude-code-security-review@main
        with:
          claude-api-key: ${{ secrets.CLAUDE_API_KEY }}
          claude-model: claude-opus-5-6
          claudecode-timeout: 20
```